**Which key do I bake into my per-session sandbox image, the API key or the environment key? Python, self-hosted Claude Managed Agents.**

Neither. In a container that serves one claimed work item, the worker uses the per-session work secret, so the client is created without a credential and `handle_item()` is called without arguments:

```python
import asyncio
from anthropic import AsyncAnthropic
from anthropic.lib.environments import EnvironmentWorker


async def main() -> None:
    async with AsyncAnthropic() as client:
        await EnvironmentWorker(client, workdir="/workspace").handle_item()


asyncio.run(main())
```

`handle_item()` reads `ANTHROPIC_SESSION_ID`, `ANTHROPIC_WORK_ID`, `ANTHROPIC_ENVIRONMENT_ID` and `ANTHROPIC_WORK_SECRET` from the environment, so your spawn script must forward them. `ant beta:worker poll --on-work` doesn't set the secret for that script; take it from the work-item JSON on stdin. Before shipping, also wire SIGINT and SIGTERM to cancel the task, so a stopped container still uploads memory changes.